To let Claude work with tabs, browsing history and web content in Mozilla Firefox, the Claude marketplace lists a plugin for that browser. Its name is Firefox Control. The marketplace entry describes it as "privacy aware", placing that phrase in parentheses after the three things it controls in Firefox: tabs, history and web content.